Total meetings, minutes and participants for the year so far can be gathered for the Zoom Meeting SDK from the Reports API. Each elapsed month's daily report is summarized by `getDailyUsageSummary(year, month)`, the requests run in parallel, and the three counts are aggregated. The output also lists each month separately and gives rounded monthly averages. In the "Minutes Calculation for Billing" guide of the partner-built Zoom plugin (anthropics/knowledge-work-plugins), the function doing this is `getMeetingSDKYTDUsage()`, and it returns:

```javascript
return {
  year,
  asOfDate: now.toISOString().split('T')[0],
  ytdTotals,
  monthlyBreakdown: monthlyResults.map(m => ({
    period: m.period,
    meetings: m.totalMeetings,
    minutes: m.totalMinutes,
    participants: m.totalParticipants
  })),
  averageMonthly: {
    meetings: Math.round(ytdTotals.totalMeetings / currentMonth),
    minutes: Math.round(ytdTotals.totalMinutes / currentMonth),
    participants: Math.round(ytdTotals.totalParticipants / currentMonth)
  }
};
```